**On call tonight, and resumes are failing in several different ways. Quick triage guide?**

A resuming request in Resumable Messages (Claude API beta, header `resumption-2026-10-08`) is one that carries a resumption token. Sort its failures like this:

- **429, any 5xx, a stream `error` event, or no response at all:** send the request again with the same token.
- **400 with a code starting `resumption_`:** read `error.details.error_code` and apply the fix for that specific code.
- **A `thread_` code on a message thread:** follow the thread error steps for Resumable Messages.

Watch the cost while you retry. Every retry that the API serves is billed, and a retry can run server tools another time.